The Patrick J. McGovern Foundation (PJMF) is a global philanthropy focused on AI and data for good, and it built Grant Guardian, a Claude-powered tool for financial due diligence, meaning the review of a nonprofit's finances before a grant is awarded. According to Anthropic's customer case study, the foundation's approach to AI centers on keeping humans in the loop. PJMF develops AI tools that augment human expertise rather than replace it. Grant Guardian follows this approach: instead of returning a yes-or-no funding decision, it helps grant makers find the areas where they need clarification or a deeper conversation with an applicant.